**Tolerating unfamiliar values in the C# SDK**

Code in the Anthropic SDK for C# is expected to keep working when it meets an enum member, a union variant or a field unknown to that version, and a failure there is an Important review finding. A related risk is a list of fields, variants or names maintained by hand while generated code holds the same members. If leaving one out would cause a bug, the list needs a tripwire test, and its absence is also Important. Both items appear in `REVIEW.md` of anthropics/anthropic-sdk-csharp.